**`NO_PROXY` entry for Claude Code's artifact host**

Adding this entry to `NO_PROXY` makes Claude Code bypass a proxy that refuses to tunnel to the artifact content host:

```text
.frame.claudeusercontent.com
```

It is an option only if your network lets Claude Code reach that host directly. Keep the entry exactly this narrow. The broader `.claudeusercontent.com` also bypasses the proxy for `bridge.claudeusercontent.com`, and organizations with IP allowlisting need to keep that host on the proxy.